**Key starts with `sk-ant-admin01-` and every directory call is forbidden**

*`GET /v1/compliance/organizations` returns 403. The key is valid. Ideas?*

That prefix marks an Admin API key, and the Compliance API's organization directory and settings endpoints reject that key type with 403 Forbidden. The only type they accept is a Compliance Access Key, which begins with `sk-ant-api01-`. Create one in claude.ai, or at admin.claude.com if your parent organization is enrolled in Centralized Management. Send it in the `x-api-key` header in place of the admin key. Give it the scopes the endpoints need as well: `read:compliance_org_data` for listing organizations, and `read:compliance_user_data` for the user, user-preference, and group-member endpoints.